The Claude marketplace listing for Contact Manager for GoHighLevel, a plugin made by MakeBox AI, includes a statement about plans: "One MakeBox plan covers all the tools and all MakeBox plugins for GoHighLevel." The tools in question are the MakeBox tools for GoHighLevel, which the same listing counts at more than 700 actions.